When Claude Opus 5.6 seems to disregard an operator instruction sent through the Claude API right after tool results, check whether the instruction says where it came from. The model might pass over one that does not identify its origin. Starting the application's text with something like "This app received the following while you were working." supplies that origin. The advice concerns mid-conversation system messages, the `role: "system"` entries inside `messages[]`.